The working folder is where Claude Cowork finds its input files and leaves its results during a renewal risk audit. The user drags the needed files into one folder, such as a CRM export of the renewal book, a product-usage CSV, and last quarter's QBR (quarterly business review) notes, and points Cowork at it. Cowork reads from that folder and writes the risk audit and the artifact link back into it.